**AWS and Google Cloud credentials on a self-hosted worker**

AWS or Google Cloud credentials belonging to a self-hosted worker let a script confirm its own tool call in a Claude Managed Agents session with async tools. Scripts are what the agent starts to make tool calls. Run those calls somewhere that can reach neither the credentials nor the cloud metadata server. A Developer API key or a Claude API access token gives a script the same ability, so the agent must never be handed one.